After moving to a new Mac, a backend developer notices that the helper that lets Claude query her local database won't start, and that a delete tool she had forbidden is available again. Both follow from how a Claude Desktop on third-party (3P) export treats local MCP servers. The export carries each server's command, but not the program that the command runs, and the command still holds the old device's paths. She either installs the program at the same path it had before or changes the path in the config file.

Her blocks didn't travel either: a tool blocked on the old device isn't blocked on the new one. To block the delete tool again, she goes to **Plugins > Your plugins > Show all**, selects the server, and opens the **Permissions** tab.